A café manager has one score on Google and another on Yelp, and her business partner asks her to blend them into a single number for their monthly meeting. The example report for the review-reputation skill in Anthropic's small-business plugin handles two such scores differently. For its sample business, Okonkwo Mechanical, it states the Google rating as 4.3 (34 reviews), down from 4.6 in the prior 90 days. It then states separately that Yelp shows 4.0 across 11 visible reviews. The report gives its reason in one sentence: "These are separate populations and are not averaged together." The people who reviewed on Google and the people who reviewed on Yelp are different groups of reviewers, so each site keeps its own rating and its own review count.